**Comparing the fixed scales in the aia-generation default template**

Several fields in the default AI impact assessment template of the aia-generation skill (ai-governance-legal plugin, anthropics/claude-for-legal) take a value from a short list.

| Location | Field | Values |
|---|---|---|
| Executive summary | Overall risk | 🟢 Low, 🟡 Medium, 🟠 High, 🔴 Very high |
| Section 1 | Deployment mode | Assistive, Augmentative, Automated |
| Section 1 | Output type | text, score, classification, recommendation, action |
| Section 1 | Status | Not started, Pilot, Production |
| Section 4 | Human in the loop | Always, Nominally (rubber-stamp risk), No |
| Section 5 | Error rate | known, estimated, untested |
| Section 7 | Consistent with policy commitment | 🟢, 🟡, 🟠, 🔴 |
| Section 8 | Likelihood and impact | L/M/H |
| Section 8 | Status | Done, Planned, Gap |

The same four colors do two different jobs. In the executive summary, a single color rates the whole system after two sentences on what the AI does and whether deployment is okay. In Section 7, "AI policy consistency", every commitment gets its own color, and 🟡 or worse forces a result: the policy is updated before deployment or the design changes.

Free-text fields accompany these lists. Section 1 wants the model or vendor and a plain-English, non-marketing account of the system. Section 4 adds the override mechanism, appeals or correction for affected parties, and a named owner, while Section 5 covers what happens to errors (surfaced, logged, corrected) and bias testing. Each row in Section 8 names a risk tied to the particular design, a specific control and an owner, and an assessment of residual risk follows the table.